Speaking with Claude in Japanese, German or another supported language takes an explicit request, even for someone who has already set a language preference before. Earlier language settings are not carried into voice conversations, and there is no automatic detection of what the user is speaking. The user either tells Claude aloud to change from English or picks the language in the voice settings' language picker. Anthropic stated these conditions for Claude's voice mode on July 23, 2026.